**Changing one region's key or bucket without touching the rest**

To switch a data control on or off for a Google Cloud project, or to set a different key or bucket for a region, a caller of the Claude API sends only what should change. Omitted controls and omitted regions keep their current settings. The request goes to this path:

```
POST /v1/organizations/providers/google/projects/{project_number}/data_controls
```

The beta endpoint that handles it is Update Google-Managed Project Data Controls.